Async tools and open workflow runs change how tool calls wait in Claude Managed Agents (beta). Under either condition, a call can be waiting for your answer while the session's status remains `running`. Answer each call when its event arrives. A separate case applies to self-hosted sandboxes: there, an `agent.tool_use` event can be waiting for your sandbox to return the result of the tool.